**Q: We fund mostly young organizations. I'd assume that a tool like Grant Guardian can be tuned so it doesn't mark them all as risky for having a short track record. True?**

That's true. Grant Guardian, the Claude-based financial review tool from the Patrick J. McGovern Foundation, lets funders configure their evaluation parameters according to their grant-making philosophy. Anthropic's case study gives your situation as its example: funders focused on supporting emerging organizations can adjust the settings so that newer nonprofits with shorter financial histories aren't automatically flagged as high-risk. The adjustment is something the funder makes in its settings, so two funders with different philosophies can apply different parameters to their reviews.